**I've got a background shell command running, a subagent working, and a `/loop` task scheduled. If I send my Claude Code session to the background, do I lose them all?**

No, those kinds of work carry over. When you move a Claude Code conversation into a background session with `/background` (alias `/bg`), running background shell commands, backgrounded subagents, and scheduled tasks created with `/loop` keep running there. An MCP task on a remote server can also carry over.

The subagent comes with a condition. It moves together with everything it started, so it carries over only when all of that work is able to move as well. Background sessions are listed in agent view, opened with `claude agents`, which is in research preview.